Marcus, a solo developer building a scheduling app, wonders whether writing down his recurring corrections for Claude Code is worth the evening it would take. He could keep fixing things by hand.

Delba de Oliveira, a member of the Claude Code team, makes the case for writing them down in her July 22, 2026 article on verification loops. She argues that the more you can encode for Claude to follow, the more often Claude's response will land closer to what you want on the very first try. The corrections you no longer have to make, she writes, free your attention for work that no skill can write down for you.

In practice, encoding means turning a repeated manual check into a skill: Marcus writes the procedure in plain English, then hands it to the skill-creator plugin or saves it as a markdown file in `.claude/skills/`.